**Quick formula for the error bar on a pass/fail eval of my Claude app?**

For a binary pass rate, the half-width of the 95% confidence interval is roughly:

```
1/sqrt(n·reps)
```

Here `n` is the number of test cases and `reps` is how many times each prompt is run.

| Test cases | Reps | Half-width |
|---|---|---|
| 25 | 2 | about ±14 points |
| 50 | 2 | about ±10 points |

Because the two terms multiply, reps and test-set size are two knobs on the same dial. Work out the figure for your own set before you settle the split for hill-climbing. One limit applies: reps tighten only the noise they re-sample, so an artifact generated once and reused across reps keeps its build variance.